Tomás maintains a documentation helper written in Python. It should never run shell commands, so he added "do not use the shell" to his prompt and rejects any attempt in his approval handler. He wants Claude not to see the shell tool at all.

A deny rule with a bare tool name does this in the Claude Agent SDK:

```python
disallowed_tools=["Bash"]
```

A bare name has no pattern in parentheses. For such an entry, the `Bash` tool definition is removed from the request, so the built-in tool is hidden from Claude entirely instead of having its calls denied one at a time. In TypeScript, add the same bare name to `disallowedTools`. A scoped entry such as `Bash(rm *)` works differently: `Bash` stays available, and only the matching calls are denied.